**What goes in `mcp_server_name`, the URL or the hostname?**

Neither. In Claude Managed Agents (beta), `mcp_server_name` takes the `name` you gave the MCP (Model Context Protocol) server in its `mcp_servers` entry. It sits on the `mcp_toolset` entry in the `tools` array and links that toolset to the server. In Python:

```python
mcp_servers=[{"type": "url", "name": "github", "url": "https://api.githubcopilot.com/mcp/"}],
tools=[{"type": "mcp_toolset", "mcp_server_name": "github"}],
```

Java and PHP spell the field `mcpServerName`, C# uses `McpServerName`, and Go uses `MCPServerName`. The same name is surfaced on MCP tool events in the session event stream, so choose one that you'll recognize when reading those events.